Wanting his hook scripts to know where messages for the current Claude Code session arrive, a build engineer tried choosing a path and writing it into the `env` block of his settings file. Nothing changed.

Claude Code supplies that path itself, in `CLAUDE_CODE_MESSAGING_SOCKET` (v2.1.224 or later). Users don't set it, and settings `env` blocks can't. In sessions that bind an inbox socket, the path to which other sessions on the machine deliver messages, Claude Code exports that path to hooks and Bash commands:

```bash
echo $CLAUDE_CODE_MESSAGING_SOCKET
```

When a session starts with messaging on, the socket is bound before any hook runs, so even the first hook can read the value. Every session exports its own socket, never one inherited from a parent, and arriving messages pass through that session's inbound controls.